**Deciding how long reused instructions stay available**

Box office clerks at a theatre consult a Claude-based helper about seating and exchange policies, often with half an hour between questions. The developer has marked the policy text for reuse in C# and wants control over how long it is kept. She also wonders which fields the marker requires.

The marker for prompt caching in the Claude C# SDK is `CacheControlEphemeral`, and it requires nothing. `new CacheControlEphemeral()` fills in `Type` as `"ephemeral"` by itself. `Ttl`, the cache lifetime, is optional and takes `Ttl.Ttl1h` for one hour or `Ttl.Ttl5m` for five minutes.

```csharp
System = new List<TextBlockParam> {
    new() {
        Text = seatingPolicies,
        CacheControl = new CacheControlEphemeral() { Ttl = Ttl.Ttl1h },
    },
},
```

Given the gaps at the box office, she picks the one-hour lifetime.